A grant writer at a charity in Sydney works in one Claude chat through a single morning, with Claude editing a budget file early and again just before lunch. The charity's usage report shows session activity on two dates, and its developer suspects a duplicate row.

The UTC calendar explains it. On November 20, 2026, the Claude Enterprise Analytics API adopted a new rule for chats in Chat and Cowork unified. A session started the first time on a UTC day that Claude successfully ran a Bash command, created a file or edited a file in the chat. It ended when that UTC day ended.

Midnight UTC falls in the Sydney morning, so the first edit opened one session and the later edit opened another. The rule reached chats gradually, so some chats still followed the previous one.